**Q: Could someone show me a minimal multi-turn example with message threads in the Anthropic Python SDK? And do tools work with them?**

A message thread is a beta feature that stores the conversation on the server. Set the model, token limit and system prompt once when you create it with `client.beta.messages.thread()`, then call `thread.send()` with the new message for each turn:

```python
thread = client.beta.messages.thread(
    model="claude-sonnet-5-6",
    max_tokens=1024,
    system="You are a support agent for Acme.",
)

first = thread.send({"role": "user", "content": "My order #4821 hasn't arrived."})
second = thread.send({"role": "user", "content": "It's been two weeks."})
```

The second call passes only the new message. Tools work too: `thread.tool_runner()` runs the tool loop over that same thread.